**Q: I'm writing a deployment file for `ant apply`, but the agent it uses doesn't exist yet, so I have no ID. Do I apply in two passes and paste the ID in?**

No second pass is needed for agents, environments or skills. In files managed by the Anthropic CLI's `ant apply`, Claude Managed Agents resources refer to each other by path, relative to the file that names them. In the frontmatter of `deployments/nightly.md`:

```yaml
agent: ../agents/summarizer.md
environment_id: ../environments/cloud.yaml
```

An agent points at a skill directory the same way:

```yaml
skills: [../skills/pr-summary]
```

`ant apply` also applies whatever the passed files reference, works in dependency order, and fills in the IDs. Passing the deployment therefore brings along its agent and environment. One exception is a deployment's `vault_ids`, which takes `vlt_...` IDs and not paths.